**A 0 or a 100% in the QuickBooks P&L summary**

Values of 0 or 100% can appear in the summary of a QuickBooks Profit and Loss report while the rows beneath contain real figures. The affected summary fields are `totalExpenses`, `grossProfit` and `grossProfitMargin`. Because of this trap, revenue, expenses and net income should come from the rows themselves or from `monthlyBreakdown`, and never from those three fields. Both the warning and the instruction to Claude come from the report-builder skill in Anthropic's small-business plugin.